Keeping real brands, logos and identifiable people out of view was the curation rule for the pictures in the ACME storefront, a demo shop with a catalog of fictional goods. A picture there represents a type of item and is not a depiction of the named product: the image paired with the ACME Select 1080p Webcam with Auto-Framing, `AR-1106.webp`, illustrates that product's category only. This rule covers the product images of the retail example in the anthropics/commerce-agents GitHub repository, and it is written down in `examples/retail/storefront-web/public/products/IMAGE-CREDITS.md`.